**Permission request not delivered to the team lead**

```text
The permission request could not be delivered to the team lead (mailbox write failed)
```

Claude Code shows this message in an agent team when a teammate's permission request for a tool call couldn't be written to the lead's mailbox file. The lead never received the request, and as a result nobody approved the tool call. It is one of the agent team protocol messages that carries its own error text.